A podcast studio found an outside vendor whose MCP server cleans up audio, and its developer wonders whether the editing agent can safely prove who it is there. The studio runs self-hosted Claude Managed Agents, whose server can sign an agent identity token, a short-lived JWT that names the agent.

The risk is impersonation. Until the token expires, anyone holding it can act as the agent at the token's audience, the receiver it was made for. Tokens should therefore go only to MCP servers run by an operator the studio trusts. The settings file sets the boundary: under each `audience`, the `urls` are prefixes that limit where the server sends a token.

```yaml
agent_identity:
  issuer: https://agents.example.com
  key_file: /run/cma-server/agent-identity/signing-key.pem
  direct:
    audiences:
      - audience: https://mcp-gateway.example.com
        urls:
          - https://mcp-gateway.example.com
```

With these settings, the server sends a token for this audience only to MCP servers under that prefix.